`scope: {"type": "organization"}` marks an all-workspaces API key in Anthropic Admin API responses on API version `2026-10-21`. The object appears when keys are listed, retrieved or updated, and it contains no `workspace_id`:

```json
{"scope": {"type": "organization"}}
```

A key that belongs to one workspace, the Default Workspace included, looks different, because its `scope.workspace_id` holds that workspace's real ID. Code that reads `scope.workspace_id` should expect the field to be absent for all-workspaces keys.